Running an M&A process involves identifying buyers, modeling the deal, writing to bidders and tracking progress, and Claude for Financial Services has a command for each. The universe of strategic and financial buyers comes from `/buyer-list`. Accretion/dilution analysis is run with `/merger-model`. Bid instructions and other process correspondence use `/process-letter`, while `/deal-tracker` follows live deals, milestones and action items. The skills behind them, buyer-list, merger-model, process-letter and deal-tracker, are in Anthropic's investment-banking plugin.